**Q: Once a math-olympiad solver has a proof, is there anything left for it to do?**

A: There is a "Look Back" phase for that moment, laid out in the solver heuristics file of Anthropic's math-olympiad plugin. It consists of four questions. Can the result be checked by plugging in small cases, such as whether n=3 matches the formula? Can it be proved differently, given that a second proof is a verification and is often shorter? Is the bound tight? If the proof shows ≤ N and the answer is exactly N, the solver should find the extremal case, and failing to find one means the bound might be loose. Finally, which hypotheses were actually used? When some went unused, the real theorem is stronger.